Having customers enter their own OAuth client ID or secret when they add a Claude connector begins with an email to Anthropic. The developer lists the form fields wanted, says for each one whether it is required, and names the page it should link to, such as the page explaining how to get the credentials. Requests for this flow, the `custom_connection` authentication type, are sent to `mcp-review@anthropic.com`.